# Design note: the `traces` settings of a Claude API telemetry destination

When an organization creates a telemetry destination with the beta endpoint `POST /v1/organizations/telemetry_destinations`, the Claude API needs just two body parameters, `endpoint_url` and `workspaces`. The `traces` object is optional, alongside `headers` and the 1 to 255 character `display_name`. A request without `traces` accepts the default for every trace setting, so it helps to know those defaults.

**`enabled`** decides whether the destination receives traces. It is true on create unless you say otherwise. Unlike the other trace settings, it cannot be `null`.

**`content_mode`** decides what the exported spans contain. The default on create is `metadata_only`, and sending `null` in an update sets it back to `metadata_only`.

**`max_content_bytes`** is the largest number of content bytes that a single exported span can hold. Content here means model prompts and responses, plus tool inputs and outputs. Valid values run from 1 up to the API's maximum. With `null`, or with the field omitted on create, the destination sets no bound of its own and only the API's maximum applies. A value that is too large produces an error that states the maximum. The cap is stored while `content_mode` is `metadata_only` and takes effect once the mode is `content`.

**`endpoint_url`** inside `traces` is for a collector that takes traces on a path other than `/v1/traces`.

The smallest valid body therefore produces a destination that receives metadata-only traces with no custom size cap:

```json
{
  "endpoint_url": "https://gateway.example.com",
  "workspaces": { "type": "all" }
}
```